**Q: How is a candidate's overall number computed in the hiring-screener skill? I'd like to be able to check the arithmetic myself.**

A: The hiring-screener skill in Anthropic's Small Business plugin applies one formula to every candidate: weighted = sum(score ÷ 3 × weight) over scored criteria. On its 0-to-3 scale, a 3 earns the criterion's full weight, a 2 earns two-thirds, a 1 earns one-third and a 0 earns none. A dash, which marks a criterion that couldn't be assessed from the submission, is excluded from both numerator and denominator, so a missing fact doesn't act like a zero. The result is reported as a percentage of assessed weight, meaning the weight actually scored.